**`x-claude-code-prev-tool-durations`**

`x-claude-code-prev-tool-durations` is a Claude Code gateway hint header (v2.1.273 or later; `CLAUDE_CODE_GATEWAY_HINT_HEADERS=1` is needed off the direct Anthropic API) giving the measured run time of the tool calls whose results the request carries. It follows a batch of tool calls, from the main session or a subagent, on that conversation's next request. The format is `<name>=<ms>;<name>=<ms>`:

```
x-claude-code-prev-tool-durations: Bash=742;Read=9
```

Each tool call that ran gets one entry in whole milliseconds, ordered by result collection. The cap is 32 entries and 4 KB, keeping the first. To parse, split on `;`, then on `=`, and percent-decode each name.